**New to Cowork here. Claude made a file in a task running on my own computer, and I'd like a copy in a different folder. What's the easy way?**

Open the file's menu and choose Download. Claude Desktop v5.11492.0 (2026-11-12) added Download to the menu of files that come from Cowork tasks running on your computer, so that you can save a copy wherever you choose. The addition covered tasks that run on your own machine, which is your situation. If the file's menu shows no Download item, check whether your Claude Desktop is older than v5.11492.0, the release that added it.